A fund operations manager has finished planning a brand-new capability for Claude and is about to make the folders by hand. She asks whether there is a faster and safer way to start.

Step 3 of the skill-creator skill, in Anthropic's financial-services repository, says that when creating a new skill from scratch, always run the `init_skill.py` script. A skill is a directory with a required SKILL.md file plus optional resources, and the script generates a template directory that includes everything a skill requires, which the guide says makes creation more efficient and reliable. The usage is:

```bash
scripts/init_skill.py <skill-name> --path <output-directory>
```

There is one exception. The step is skipped only if the skill being developed already exists and iteration or packaging is needed; in that case the author continues to the next step.